Last week a freelance photographer asked Claude to outline a five-day road trip, and he liked the result. Now he wants that plan in a more interactive form, and he does not want to rebuild it from nothing. His sister, who is arranging a separate holiday, has no plan at all yet.

The TravExp plugin, which creates interactive travel itineraries in Claude, covers both starting points. Its Claude marketplace listing says a user can start fresh with a new trip plan or instantly transform any Claude-generated itinerary into a TravExp experience. The photographer takes the second route and converts the road trip that Claude already wrote. His sister takes the first and begins a new plan from scratch.

In either case, the listing says the user can then continue refining the trip on TravExp with one click.